Word arrives from the administrator of a recipe-box company that the breached link is shut on Claude's side. Now the Kubernetes workloads have to go, in the right sequence.

For a Claude Enterprise MCP tunnel installed with Helm, the engineer runs these four commands as soon as the Owner has archived the tunnel, never earlier. They cut open calls.

```bash
kubectl delete deployment,replicaset -n mcp-tunnel -l app.kubernetes.io/instance=mcp-tunnel --cascade=orphan
kubectl delete pod -n mcp-tunnel --grace-period=1 \
  -l app.kubernetes.io/instance=mcp-tunnel,app.kubernetes.io/component=gateway
helm uninstall mcp-tunnel -n mcp-tunnel
kubectl -n mcp-tunnel get pods
```

The deployment and replica sets are deleted first, then the gateway pods, then the Helm release, and the last command lists what remains. Two variations apply. Installs managed by Argo CD or `kubectl apply` leave out the `helm uninstall` line. With Argo CD, automated sync is turned off before any of the commands run.